During a support call, a systems administrator at a hotel group wants a quick answer about which Slack channels and workspaces a Claude Tag Bundle is attached to. He has a terminal open and no time to write a program.

One curl command to the Claude API's beta List Bundle Targets endpoint does it:

```bash
curl https://api.anthropic.com/v1/organizations/claude_tag/bundles/$BUNDLE_ID/targets \
    -H 'anthropic-version: 2026-10-21' \
    -H 'anthropic-beta: experimental-claude-tag-2026-10-21' \
    -H "Authorization: Bearer $ANTHROPIC_API_KEY"
```

He sets `BUNDLE_ID` to the Bundle's identifier, which starts with `capp_`, and `ANTHROPIC_API_KEY` to his API key. The key travels as a Bearer token in the `Authorization` header. The reply lists the attached channels and workspaces that his organization owns, newest first, 20 per page by default.